A grants officer at a medical school is helping an investigator whose study is paid for by a federal health award, and he would like the document's opening pledge to mention the award's terms. The clinical-trial-protocol skill, a Claude Code skill in Anthropic's anthropics/healthcare repository, has an option for this among the two templates for its Statement of Compliance.

The second template says the trial will be conducted in accordance with International Conference on Harmonisation Good Clinical Practice (ICH GCP), applicable US Code of Federal Regulations (CFR), and the Terms and Conditions of Award of a National Institutes of Health (NIH) Institute or Center (IC). The funder's name is a blank to fill in:

```
<specify NIH Institute or Center (IC) > Terms and Conditions of Award
```

The template also states that "All personnel involved in the conduct of this study have completed Human Subjects Protection and ICH GCP Training." Step 2 of the skill selects one of the two templates.